A podcast hosting company exports Claude telemetry from a chosen set of workspaces. An onboarding tool must show which workspaces feed the export, attach new ones and detach retired ones.

Claude Platform on AWS calls the export target a telemetry destination and provides three `aws-external-anthropic` IAM actions for its workspace membership:

- `GET /v1/organizations/telemetry_destinations/{id}/workspaces` requires `ListAccountTelemetryDestinationWorkspaces`.
- `POST /v1/organizations/telemetry_destinations/{id}/workspaces/{workspace_id}` requires `AddTelemetryDestinationWorkspace`.
- `DELETE` on that same path requires `RemoveTelemetryDestinationWorkspace`.

The list action is account-scoped and needs `Resource: "*"`. The add and remove actions apply to the workspace in the route, and only on a destination whose **Workspaces** option is **Selected**. Changing an **All except** list takes `UpdateAccountTelemetryDestination`. A policy that denies `Create*`, `Update*` or `Delete*` still allows adding and removing workspaces.